**Why is Deepgram so committed to Claude specifically? Is it only about the model?**

Deepgram's VP of Engineering, Kris Efland, points to what surrounds the model. "Claude is the only frontier model where the surrounding system is good enough that we've reshaped our own infrastructure around it," he said in Anthropic's case study. He also said, "The differentiator is the ecosystem with Claude Code, Cowork, MCP, skills, and subagents." MCP is the Model Context Protocol, which Claude Code uses to connect to other systems.

One concrete case of that reshaping is a terminal API that Deepgram open-sourced so that agents could drive terminal I/O directly. The company changed its tooling to suit the agent rather than adapting the agent to the tooling.